**Committing a project's `.claude/` directory**

A project's `.claude/` directory holds Claude Code's project settings, rules, skills, subagents and other configuration. When the project uses git, commit most of these files so that they are shared with the team. Personal files are the exception: `.claude/settings.local.json`, which stores one person's settings for the project, is an example of a file to keep out of your commits.